Where do agents, sessions, and session history get stored if you run only the sandboxes? A self-hosted sandbox does not move them to you. Holding them on your own infrastructure means operating the entire Managed Agents (beta) service, an offering called self-hosted Claude Managed Agents that you request through your Anthropic account team. Even then, conversation history and tool results are sent to Anthropic with each model request by default.